Setting up an Anthropic Cookbook notebook involves a few conventions. Related packages are installed together in one command, and `%%capture` hides the pip install output. The notebook uses `dotenv.load_dotenv()` in preference to `os.environ`, and a `MODEL` constant is defined at the top. Readers are also told which knowledge and tools they need, including the Python version and API keys. An auditor checks each of these points using the Prerequisites & Setup list in the cookbook-audit skill of anthropics/claude-cookbooks.